**New to the Python SDK: where do I put `anthropic-version`?**

Q: I saw a cURL snippet for connecting a bucket that had a version header and a bearer header. I'm using Python and can't tell where those belong in my code.

A: You can leave both out. When you set up customer-owned storage for Enterprise Frontier Safeguards (EFS, in beta) through the Admin API, the Anthropic Python SDK sends your credential and the `anthropic-version` header for you. The other SDKs and the `ant` CLI do the same. Your part is the environment: set `ANTHROPIC_AUTH_TOKEN` to an `org:admin` access token from an admin account, and unset `ANTHROPIC_API_KEY`.

One value still needs attention. On workspace requests that set `inference_data_privacy`, the SDK doesn't add the beta header, so pass `efs-2026-10-01` to it yourself.